**Q: I'm new to Anthropic's small-business plugin. What does it do if my software has no Claude connector at all?**

The plugin's build-connector skill, in the GitHub repository anthropics/knowledge-work-plugins, has a fallback for that case. When its discovery step turns up no native Claude connector, it follows a reference file called `use-zapier.md`, which describes building the connection through the Zapier MCP server. That file covers authenticating to Zapier, checking whether the app or the needed action exists there, connecting the app's own account, enabling exactly the actions named in the agreed scope, testing against the owner's actual use case, and estimating the Zapier task bill.